**Recovering a skill or plugin removed by claude.ai sync**

A skill or plugin that vanished from Claude Code because you switched it off on claude.ai, or stopped syncing, can still be retrieved for a limited time. The usual deadline is the `cleanupPeriodDays` retention period, 30 days by default. Earlier deletion is possible when a folder has passed 7 days in age and three newer copies exist, or when the trash exceeds 1,024 folders. Check `~/.claude/skills/.trash/` for skills and `~/.claude/plugins/.trash/` for plugins.